Ingrid is porting an upload script to her employer's Azure environment. She copied the `Authorization: Bearer` line from the direct Claude API version and wonders whether it carries over.

The documented Upload File example for Microsoft Foundry authenticates differently: it sends the key in an `api-key` header. The URL also changes, using the Foundry resource name as the subdomain and an `/anthropic/v1/files` path:

```bash
curl https://$ANTHROPIC_FOUNDRY_RESOURCE.services.ai.azure.com/anthropic/v1/files \
    -H 'Content-Type: multipart/form-data' \
    -H 'anthropic-version: 2026-10-21' \
    -H "api-key: $ANTHROPIC_FOUNDRY_API_KEY" \
    -F 'file=@/path/to/file'
```

Ingrid replaces her bearer line with the `api-key` header, sets `ANTHROPIC_FOUNDRY_RESOURCE` and `ANTHROPIC_FOUNDRY_API_KEY`, and leaves the content type, version header and `-F` form part as they were.